**Troubleshooting: MCP Interest Group status under SEP-1302**

These entries cover Interest Groups (IGs), the problem-focused discussion groups of the Model Context Protocol (MCP) community, as defined in the governance proposal SEP-1302.

**"Our IG has gone quiet. What counts as enough activity?"**
SEP-1302 sets two measures joined by "and/or". One is a minimum of one substantive thread or conversation per month. The other is a live meeting with 3 or more unaffiliated individuals attending.

**"We have been running for a long time. Does the group expire?"**
It does not. Retirement happens only when community moderators or core+ maintainers decide that the IG is not meeting expectations. A successful IG continues in perpetuity.

**"I posted the template and cannot see a vote."**
The template goes in the #wg-ig-group-creation Discord channel, but the vote does not happen there. After reviewing the request, a community moderator calls the vote in the private #community-moderators channel. Approval requires a majority positive vote by members across a 72-hour period.

**"The group was approved, and then the decision changed."**
The process allows this. An approval can be reversed at any time, such as when more input arrives, and core and lead maintainers have a veto.

**"What I see today does not match the SEP's text."**
SEP-1302, "Formalize Working Groups and Interest Groups in MCP Governance", was created on 2025-08-05 by tadasant as an unsponsored Standards Track proposal. Having reached Final status, it stands as a historical record and is not updated for later changes. For authoritative requirements, consult the current MCP specification and its changelog.